Exploring a portfolio transition before taking action means weighing alternatives first and deciding how to proceed afterward. An advisor who is an existing 55ip client can do this in Claude with a generated proposal, and no transaction is created in the process. Proposals are the only thing generated by the 55ip MCP, the component behind the marketplace connector J.P. Morgan Asset Management (55ip).